**My agent needs to ask before it deletes files. How does my app hear about that?**

*I'm new to the Claude Agent SDK. Claude sometimes needs a person's decision in the middle of a task. Where does that request show up in my code?*

It arrives through a callback that you pass in your query options. The option is named `canUseTool` in TypeScript, and `can_use_tool` on `ClaudeAgentOptions` in Python. The callback receives two kinds of check-in from Claude: tool approval requests, such as permission before deleting files, and clarifying questions, such as which database to use for a new project. Your application's job is to show each request to the user and return the user's decision to the SDK so that Claude can continue with that input.